**If Claude Fable 5.2 is supposed to be a better writer, why would its end-of-task summaries need special prompting?**

Writing quality and reader context are separate issues. On quality, early testers ranked Claude Fable 5.2's writing above Claude Fable 5.1's and found its clarity similar to Claude Opus 5.5's.

The context gap appears after long agentic work. Whoever reads the final report usually hasn't seen the tool calls the model made or the files it opened, so the report has to be understandable without any of that. If you have Claude Fable 5.2 produce final reports or handoffs, add system prompt text asking for self-contained messages aimed at a reader who lacks that background, and adapt it to your readers and product.